Why could a Model Context Protocol (MCP) host application not take over polling from the agent when a server offered separate tools to start work, check its status and fetch its result? The host had no uniform shape to build on. Each server followed its own convention, with three tools for one operation in a simple case and a larger number for complex, multi-step operations. SEP-1686, created on 2025-10-20, gave this as a drawback of tool-splitting.